**Q: My script resumes Claude Code worktree sessions with `claude -p`. Sometimes stderr shows a worktree message and the run carries on, and sometimes it dies. What's the rule?**

Look at the prefix. When a session that ran in a git worktree is resumed in a non-interactive `-p` run or through the Agent SDK and can't return to the worktree, there are two outcomes:

- A `Notice:` message on stderr means the session continues, but without worktree isolation.
- An `Error:` message means Claude Code refuses the resume and stops.

A run that finishes after a `Notice:` therefore didn't have the worktree's separate copy of the files. A removed worktree produces the notice; an unverified or refused worktree produces an error.